The month-end-prep skill in Anthropic's Small Business plugin has a fallback for when Xero is not connected or not authorised, meaning that no Xero entry works. It tells Claude to ask the owner for two exports from Xero. One is the Profit and Loss report for the month. The other is the Account Transactions report, with all accounts selected, for the same period. Both are required because one does not contain the other.